# How to run a triage-then-escalate agent on Claude Haiku 5.5

This pattern uses Claude Haiku 5.5 on the Claude API for routine turns and hands hard ones to a larger model, keeping the `thinking` blocks from earlier turns usable where possible.

**Step 1. Pick an escalation model that reads Claude Haiku 5.5's blocks.** The options are Claude Opus 5.5, Claude Sonnet 5.5, Claude Fable 5.2, Claude Mythos 5.2, Claude Opus 5.6 and Claude Sonnet 5.6. Conversations begun on Claude Haiku 4.5 can join too, since their reasoning carries over to Claude Haiku 5.5. With any model outside that list, Claude Haiku 5.5's blocks are dropped.

**Step 2. Plan for a loss on the way back.** Returning to Claude Haiku 5.5 from an Opus 5-series model, Claude Sonnet 5.5, or a Claude Fable or Claude Mythos model is a downgrade. The response is a 200 whether `prefix_mismatch_behavior` is `"error"` or `"drop_block"`, and with the beta header each unreadable block is reported:

```
{"type": "thinking_dropped", "reason": "model_binding_mismatch", "path": ...}
```

**Step 3. Choose the thinking setting per turn, and match `block_binding` to it.**

| `thinking` on Claude Haiku 5.5 | `block_binding` | `drop_block` |
|---|---|---|
| `{"type": "adaptive"}` | works | available |
| `{"type": "disabled"}` (effort `high` or below) | 400 | unavailable |

**Step 4. Protect the history on thinking-off turns.** The prefix check, which tests that nothing before a block has changed, keeps covering blocks already in the conversation. With thinking disabled and only the beta header sent, an edited history was observed to list `thinking_mismatch_allowed`. Append new messages without altering old ones, or strip the thinking blocks starting at the edited turn.